Network timeouts plague a travel agency's workflow engine, which turns down some agents' appeals for a higher Claude cap. The engineer keeps a home-made log of past rejections so that a replayed step never sends the same call twice.

For Claude Enterprise organizations, the Spend Limits API already makes that replay safe. `POST /v1/organizations/spend_limit_increase_requests/{id}/deny` is idempotent on `denied`: repeating it on an increase request that was already denied returns HTTP 200 with the existing resource. The engine can treat that response as success.

A different outcome appears when the request is already `approved`. The endpoint rejects that call, which tells the automation that it has met a conflicting decision rather than its own retry. Both statuses are terminal. The call needs an Enterprise Admin API key with the `write:spend_limits` scope, and Claude Console organizations do not have this API.